**Q: Our owner says she uploaded our report-formatting skill in Claude's organization settings. I assume each of us still has to upload our own copy to use it?**

No, that step isn't needed. On Claude Team and Enterprise plans, a skill that an owner uploads through Organization settings > Plugins & skills becomes available to everyone in the organization. You'll find it in Claude under Customize > Skills, without uploading the file yourself. Removing that duplicated effort is what provisioning does: the owner adds the skill once, and individual users no longer each have to upload the same skill. Skills do require code execution to be enabled for the organization.